# Code review: an optional field in a Python Agent SDK tool

The change under review defines an MCP tool with the `tool()` decorator from the Python Agent SDK. Its input schema is a TypedDict class.

```python
from typing import Any, NotRequired, TypedDict
from claude_agent_sdk import tool


class ForecastArgs(TypedDict):
    latitude: float
    hours: NotRequired[int]


@tool("get_forecast", "Get the hourly forecast for a location", ForecastArgs)
async def get_forecast(args: dict[str, Any]) -> dict[str, Any]:
    hours = args["hours"]
    return {"content": [{"type": "text", "text": f"{hours}-hour forecast for {args['latitude']}"}]}
```

**Blocking: `args["hours"]`.** Marking `hours` as `NotRequired` leaves it out of the schema's `required` list, so a call may arrive without it. Read it with a fallback, as in `args.get("hours", 12)`. Direct indexing is fine for `latitude`, which is not marked `NotRequired`.

**Suggestion: describe the fields.** Neither field has a description. In a TypedDict schema, as in a simple type mapping, `Annotated[type, "description"]` sets one. For the optional key, `Annotated` goes inside `NotRequired`:

```python
class ForecastArgs(TypedDict):
    latitude: Annotated[float, "Latitude coordinate"]
    hours: NotRequired[Annotated[int, "How many hours of forecast to return"]]
```

Add `Annotated` to the `typing` import line as well.

**Question: which Python versions run this?** Importing `NotRequired` from `typing` works on 3.11 and later. If 3.10 is a target, `TypedDict` and `NotRequired` both have to come from `typing_extensions`, which the SDK installs on Python 3.10.

**Approved as written.** The decorator receives the name, the description, and the schema class in the right order. The handler is `async`, takes `args: dict[str, Any]`, and returns a dict whose `content` list holds a block with `"type": "text"` and a `"text"` value.